**Comparison: vault, webhook, and environment actions side by side**

Claude Platform on AWS names its AWS IAM actions in `VerbNoun` form under the `aws-external-anthropic` prefix. Vaults, webhooks, and environments share most verbs, and the differences show up when they are lined up.

| Verb | Vaults | Webhooks | Environments |
| --- | --- | --- | --- |
| Create | `CreateVault`: `POST /v1/vaults` | `CreateWebhook`: `POST /v1/webhooks` | `CreateEnvironment`: `POST /v1/environments` |
| List | `ListVaults`: `GET /v1/vaults` | `ListWebhooks`: `GET /v1/webhooks` | `ListEnvironments`: `GET /v1/environments` |
| Get | `GetVault`: `GET /v1/vaults/{id}` and credential reads | `GetWebhook`: `GET /v1/webhooks/{id}` | `GetEnvironment`: `GET /v1/environments/{id}` and work item reads |
| Update | `UpdateVault`: `POST /v1/vaults/{id}` and credential writes | `UpdateWebhook`: `POST /v1/webhooks/{id}` | `UpdateEnvironment`: `POST /v1/environments/{id}` |
| Archive | `ArchiveVault`: `POST /v1/vaults/{id}/archive` | none listed | `ArchiveEnvironment`: `POST /v1/environments/{id}/archive` |
| Delete | `DeleteVault`: `DELETE /v1/vaults/{id}` | `DeleteWebhook`: `DELETE /v1/webhooks/{id}` | `DeleteEnvironment`: `DELETE /v1/environments/{id}` |

Two of the three resources add an action with its own verb. Webhooks have `RotateWebhookSecret`, mapped to `POST /v1/webhooks/{id}/regenerate_signing_secret`. Environments have `ProcessEnvironmentWork`, which a self-hosted sandbox worker uses to poll for, acknowledge, heartbeat, stop, and post results on work items. It is part of the `AnthropicSelfHostedEnvironmentAccess` managed policy and belongs only with principals running such workers.

Vaults have no extra verb. Their `UpdateVault` action is broader than the route `POST /v1/vaults/{id}` suggests, since it also handles creating, updating, archiving, and deleting individual credentials.